# How to Cite and Link an Earnings Update Report

The earnings-analysis skill in Anthropic's `anthropics/financial-services` repository has Claude verify a quality checklist at Step 15, before publishing. Of its five areas (Content, Formatting, Accuracy, Citations and Timeliness), Citations is the one marked mandatory. These steps satisfy it.

1. **Take stock of the exhibits.** The DOCX report embeds all 8-12 charts throughout, adds 1-3 summary tables, and includes a complete sources section with clickable hyperlinks.
2. **Attribute each figure and table.** A figure names a specific document and its date. A table carries a specific document reference.
3. **Date the consensus.** The beat/miss analysis compares results with estimates, and it must cite where its consensus figure came from, with the date.
4. **Cite guidance twice.** A change in company guidance needs a citation for the current guidance and another for the prior guidance. The prior guidance is hyperlinked to the prior quarter's materials.
5. **Footnote key statistics.** Footnotes point to a specific page or slide.
6. **Identify speakers.** A quotation from the earnings call gives the speaker and an approximate timestamp.
7. **Link the primary documents.** All SEC filings link to the EDGAR viewer. The earnings release, the transcript and the presentation are each hyperlinked.
8. **Remove raw URLs.** Every URL appears as a clickable hyperlink, never as plain text.
9. **Test the links.** The checklist's test is that Ctrl+Click opens the correct page.